An events team kept a pinned note in Slack with background they pasted into every request, because Claude forgot everything between mentions. Someone also had a calendar reminder to ask the same Monday question by hand.

Those workarounds came from the earlier Claude in Slack (Legacy), which spawned a session per request, had no memory and did no standing work. Claude Tag (New) changes each of these. A thread has one persistent session, shared with the channel, so follow-ups in the thread continue the same work. Claude has per-channel memory, plus workspace notes shared from public channels. For recurring jobs like the Monday question, Claude Tag supports standing work: routines and channel watching. These come with the New version, so the channel's **Claude Tag version** must be **New** rather than **Legacy (disabled)**.